**Q: Can I put a specific date in the kickoff text for a scheduled agent?**

Not under the launch-your-agent skill's rules. A Claude Managed Agents scheduled deployment replays the same `initial_events`, which carry the kickoff, on every run, so a literal date written there would be repeated unchanged each time the schedule fires. The skill therefore requires relative dates in anything reused on a schedule, which includes both the kickoff text and the system prompt. Its examples of acceptable wording are "today" and "the last N days as of this run". A weekly report, for instance, would ask for the last 7 days as of this run instead of naming a calendar range.